Seconds after giving Anthropic a role on her company's Azure vault, a developer building a hotel booking assistant tests the key in the Claude Console and sees it fail. She wonders whether to start over.

Waiting is a sensible first move. For customer-managed encryption keys (CMEK) on Azure Key Vault, a new role assignment can take a few minutes to come into effect, so she pauses and clicks **Verify** again.

Should it still fail, three other causes remain. The key's current version needs the correct organization tag. The key must be of a supported type, and an AES key shorter than 256 bits fails; in either case she creates a key of a supported type and adds that one instead. Finally, the vault's network rules may block Anthropic, so she compares them with the vault settings Anthropic needs.